Grant verification for Claude Managed Agents workload authorization grants (short-lived agent JWTs, in beta by request) consists of ten checks, and the authorization server runs all of them before it issues an access token:

1. Issuer
2. Signature
3. Type
4. Audience
5. Time
6. Resource
7. Your identifier (`aud_tenant`, if you use it)
8. Caller
9. Scope
10. Replay

None of the ten replaces another.